**Where the `mcpdo` daemon keeps its files**

The log, token, lock and socket of `mcpdod`, the daemon that holds connections for the experimental MCP Inspector client `mcpdo`, sit together in one directory. By default that is `~/.mcp-inspector`, unless `MCP_STORAGE_DIR` is set, in which case its value is used. Catalog, storage and secret-store environment variables work for `mcpdo` as they do for the other Inspector clients. The additional variable that names the daemon's directory is `MCP_INSPECTOR_DAEMON_DIR`.